**What preprocessing should outside text get before it goes in a tool result?**

*My Claude Platform tools return fetched pages, emails and sometimes files from a repo. Any cleanup step first?*

Your code should do two things to third-party text. First, say where it came from, in the same result that carries it; for example, state that it is the body of an email from an outside sender. Second, escape angle brackets by replacing `<` with `&lt;` and `>` with `&gt;` before the text goes into the result.

The escaping has an exception: skip it for text that Claude must see exactly, such as source code that it edits. These steps lower the risk of prompt injection but don't remove it, so keep enforcing risky steps in your own code.